Nothing gets issued from your own new certificate authority (CA) until three things are done on a Claude Enterprise MCP tunnel: the outgoing CA's fingerprint is printed and in your records, the new CA exists, and you and an Owner have added it to the tunnel. These steps apply when you supplied a CA along with its key. A tunnel with several installs then waits for all of them to serve the new certificate before the step named **Test the tunnel**, which uses a tool call.